Rahul builds on the Agent SDK and needs to read the whole set of instructions that a session sent to the model. The preview in his Claude Code traces, `system_prompt_preview`, stops after 500 characters.

Claude Code emits the full text as a separate event, `claude_code.system_prompt`. It carries the complete system prompt, cut only at the content limit, which is 60 KB by default. The event requires `OTEL_LOG_USER_PROMPTS=1` under detailed beta tracing, which is activated by `ENABLE_BETA_TRACING_DETAILED=1` and `BETA_TRACING_ENDPOINT`. Agent SDK and `-p` sessions need no allowlisting, but interactive CLI sessions do.

Rahul shouldn't expect one event per request. It arrives the first time a session sends each distinct system prompt, and once more after compaction. Detailed beta tracing has a high export volume, so he should use it while debugging and leave it off in production.